Felix juggles several Claude Code sessions through the day. Each time he types `claude`, he lands in a blank conversation and then navigates away to agent view, which is where he meant to go.

The global config key `defaultToAgentsView` changes that starting point. It is a Boolean whose default, `false`, makes `claude` with no arguments start a new conversation. With `true`, the same bare command opens agent view instead, unless agent view is turned off.

Felix adds the key to `~/.claude.json`, as Claude Code ignores it in `settings.json`:

```json
{
  "defaultToAgentsView": true
}
```

The `/config` menu offers the same switch under the name **Open agents view by default**. That entry is absent when agent view is turned off.